Before a new value is written to a Legal Builder Hub config, the user is meant to see the current value, supply the replacement, hear what it changes downstream, and confirm. Changes are handled singly, so the full cold-start interview is not repeated. These are the instructions given to Claude by the `customize` skill, run as `/legal-builder-hub:customize`, in Anthropic's claude-for-legal GitHub repository.